**Zoom reports: are a meeting's details and its list of attendees two separate endpoints? I assume so.**

Yes, they are separate. The REST API Reports reference of the partner-built Zoom plugin for Claude, in the anthropics/knowledge-work-plugins repository, lists two per-meeting report endpoints.

The Meeting Details Report:

```bash
GET /report/meetings/{meetingId}
```

The Meeting Participants Report:

```bash
GET /report/meetings/{meetingId}/participants
```

Both paths take the placeholder `{meetingId}` for the meeting in question. The only difference in the path is the trailing `/participants`, which selects the participants report instead of the details report.